"It is designed for us, by us, with us" is how one lender's chief executive described a financial model trained on the lender's own inclusive lending data. Her reasoning, given in June 2026, was that a model built on traditional finance's idea of success would disrupt the whole point of community development financial institutions. That industry, she said, was deliberately created about 35 years before for low- and moderate-income entrepreneurs and communities whom banks historically excluded or whose needs fall below banks' check sizes. The speaker was Bulbul Gupta, CEO and President of Pacific Community Ventures.